**Q: How do I disable origin checking in the MCP Inspector? I tried leaving `ALLOWED_ORIGINS` empty, then tried `localhost:8080`, and neither helped.**

You can't disable it, because the MCP Inspector has no setting that turns origin validation off. An empty `ALLOWED_ORIGINS` leaves the check running and falls back to the default list.

Your second attempt failed for a different reason: every entry has to include its scheme, and a value without one, like `localhost:8080`, is dropped with a warning. Write full origins:

```
ALLOWED_ORIGINS=http://localhost:8080,http://127.0.0.1:8080
```

This list replaces the default one, so name each origin you intend to browse from.